A team's written AI governance policy and its actual practice can drift apart, and the AI Governance plugin (`ai-governance-legal`) in Anthropic's claude-for-legal repository includes an agent that looks for this and suggests updates. Without an outputs folder, set during setup, the agent's sweep will not work, although a user can still query it directly. That agent is `policy-monitor`, invoked as `/ai-governance-legal:policy-monitor`.